Take a travel-planning chat with two user messages and two assistant replies that have just been summarized through the Claude API. The request for the third user message no longer includes those four. Its `messages` list opens with the summary object and continues with the new user turn, so Claude finds the summary where the itinerary discussion once was. That summary object is the `compaction` block from on-demand compaction, which is in beta under `compact-2026-09-04`. Removing the old turns and placing the block first are the application's jobs.